**Q: Checklist of infrastructure for shipping an enterprise agent?**

Anthropic's article "Don't let infrastructure slow down your agent build" (December 14, 2026) lists seven pieces in the production-ready stack, which both the agent and its evals depend on:

1. Backend access and capacity
2. A test case schema and data intake
3. An MCP gateway
4. An agent runtime
5. An observability platform
6. An evaluation harness
7. An agent release CI/CD pipeline

Security, governance and compliance requirements also apply. The article doesn't cover them in depth, because most enterprises settle them when they first adopt Claude, not when they build a particular agent.